**Design note: Slack dimensions in an existing usage dashboard**

The dashboard reads the legacy Claude Enterprise report `GET /v1/organizations/analytics/user_usage_report` with a `read:analytics` key. This note covers the three fields that describe Claude Tag, the Claude product in Slack. Each one is populated only when its own name is in `group_by[]`.

**Coverage limit.** The report includes only usage attributed to a user account, so Claude Tag usage in Slack channels is left out. One-to-one direct messages are included only for members who have connected a Claude account.

**Category panel (`claude_tag_category`).** The field defines five spend categories:

- `engaged`: a person addressed Claude in a channel or thread
- `proactive`: Claude responded without being addressed
- `scheduled`: a scheduled routine ran
- `monitoring`: Claude watching a channel it was asked to monitor
- `dm`: direct messages with Claude

Usage that is not Claude Tag has a null category. New categories may be added over time, so the panel renders unknown strings instead of rejecting them.

**People panel (`claude_tag_user_id`).** The value is a Slack user ID such as `U0123ABCDEF`, so it must not be joined against claude.ai user IDs. It is null outside Claude Tag and for Claude Tag usage that has no single attributed user, for example `monitoring`, and `proactive` usage that Claude initiated. The panel's rows can thus sum to less than the Claude Tag total. The dashboard's team selector is disabled here, because this field cannot be combined with `group_by[]=rbac_group_id` or the `rbac_group_ids[]` filter.

**Channel panel (`slack_channel_id`).** This is the Slack channel where the usage originated. Null covers usage outside Slack, some Claude Tag usage with no channel recorded, and usage recorded before channel attribution was enabled.

Any new build should target `GET /v1/organizations/analytics/usage`.